Diego already runs automated code review from his own build job. He would like the model's turn-by-turn loop to run on a hosted service, and he assumes that would let him drop his local tooling.

With the `pr-review-crew` quickstart from anthropics/claude-quickstarts, the first half is possible and the assumption is wrong. Setting `CREW_RUNTIME=managed` runs the same crew of Claude review agents with the model loop on Claude Managed Agents:

```bash
CREW_RUNTIME=managed python /path/to/pipeline.py --repo . --base origin/main --head HEAD
```

This runtime is an adapter, implemented in `managed.py` and `managed_tools.py`. Every tool still runs in Diego's own job, so it needs the same setup as the default runtime: Linux, Python 3.11 or later, git, an Anthropic API key and `bubblewrap`. The managed runtime also needs `ripgrep`, which its search tools use.